**Q: Why did MCP put the method and tool name in headers? Wouldn't a URL path have worked?**

SEP-2243, the MCP proposal created 2026-02-04 for the Streamable HTTP transport, mirrors request data into headers such as `Mcp-Method` and `Mcp-Name`, and gives five advantages over the URL path:

- All widely used network load balancers can route on HTTP headers.
- Clients and servers can more easily support multiple MCP versions.
- The existing Streamable HTTP endpoint structure stays unchanged.
- Header values can hold characters like `/`, `?` and `#` that would need encoding in a URL.
- Very long values avoid URL length limits.

This is the reasoning of a proposal that is now Final and kept as a historical record. The current MCP specification holds the authoritative requirements.